A contractor built a scored test suite for a library's Claude-powered catalog assistant. It reports 84%, but the head librarian shrugs at the number, because she was only ever told that the tests "cover common patron questions."

The missing step is her sign-off on the inputs. In the `/claude-api build-eval` workflow, the app's owner is shown the actual inputs of the eval, the graded test set, and not a summary. She is asked whether they represent what the app really sees, whether obvious cases are missing, and whether any included cases don't matter. Work doesn't proceed until she has looked and said yes. If her answer is "mostly, but...", the "but" is fixed and she sees the set again. This approval is what makes her trust the final score; skipping it yields an eval that is technically runnable and practically ignored.